A developer translating a Managed Agents API request into HCL for the beta Anthropic Terraform provider has to move each type name out of the `type` field and make it the map key. JSON such as `{"type": "auto"}` turns into `{ auto = {} }`, with an empty object as the value. Turning off one tool in an agent toolset works by tool name: the entry `{ web_fetch = { enabled = false } }` goes in the toolset's `configs` list.